A job whose description calls for the web is the case for turning on the web tools in Claude Managed Agents; an open-ended or general-purpose assignment is not. For a job that does need both, the developer marks `web_fetch` and `web_search` with `"enabled": true` in the `tools` sent to `POST /v1/agents` under the `managed-agents-2026-04-01` beta. These per-tool switches are `name` and `enabled` pairs in the `configs` array of `agent_toolset_20260401`.

```json
"tools": [
  {
    "type": "agent_toolset_20260401",
    "default_config": { "permission_policy": { "type": "auto" } },
    "configs": [
      { "name": "web_fetch", "enabled": true },
      { "name": "web_search", "enabled": true }
    ]
  }
]
```